Most turns in a brewery's batch log assistant add two or three blocks to the Claude conversation and reuse the earlier history. On bottling day a brewer uploaded 20 tank notes, each as its own block, and that request reused nothing.

The app uses Claude prompt caching with one breakpoint, a `cache_control` field on the last block of each Messages API request. That setup hits only while each turn adds fewer than 20 blocks, because the backward search covers 20 positions including the breakpoint itself.

The previous request wrote its entry at block 15. The new request had 35 blocks with its sole breakpoint on block 35, so the system checked blocks 35 through 16 and found nothing. Block 15 was one position outside the window. A second breakpoint at block 15 would have started another lookback window there and found the entry.